An append-only conversation is one where each Messages API request adds new content at the end and leaves what came earlier untouched. Conversations with Claude Haiku 5.5 should be kept this way. The reason is that a Claude Haiku 5.5 thinking block, the content block that carries the model's reasoning, remains valid only as long as everything sent before it stays the same. That covers three parts of the request: the `system` prompt, the `tools`, and every earlier message.